The workflow's clock is the way to give a Claude Managed Agents (beta) dynamic workflow run the date and time, which the run's agents don't otherwise know. Today the workflow can read the clock in UTC, although the API doesn't promise this. The system prompt asks for it like so:

```text
Take the current time inside the workflow and give the date and time to every agent.
```

Because the workflow does the reading, the approach also works for an agent that has no `bash`.